# Decision guide: conditional questions in `/matter-intake`

Several steps of the `/matter-intake` skill in the litigation-legal plugin (anthropics/claude-for-legal) branch on an earlier answer. This guide covers materiality, internal owners and the legal hold.

**How material is the matter?** Classify it against the house thresholds in the config file `~/.claude/plugins/config/claude-for-legal/litigation-legal/CLAUDE.md`, choosing among `reserved | disclosed | monitored | none`.
- For `reserved`, record the reserve amount and whether finance has been notified.
- For `disclosed`, record the filing and the footnote location.

**Who inside the company owns it?** Candidates come from the landscape part of the same CLAUDE.md file. The skill asks for a business lead and leaves room for other stakeholders. Three roles depend on the matter:
- An employment matter brings in an HR partner.
- Reputational risk brings in a comms contact.
- A data or cyber element brings in the CISO.

**Has a legal hold been issued?**
- If it has, record the date, the scope and the custodians as a list of names. Set the next refresh date, which by default falls six months after issuance and is adjusted matter by matter.
- If it has not, consider whether this is active litigation or litigation is reasonably anticipated. When either is true, the skill has Claude raise an urgent flag and offer to issue the hold after intake completes by running the command below, where `[slug]` is the matter's short identifier.

```
/litigation-legal:legal-hold [slug] --issue
```